To run any of the six programs in the building-blocks folder of Anthropic's cwc-workshops repository, the workshop API key has to be exported as `ANTHROPIC_API_KEY` in the same shell that launches the file.

```bash
export ANTHROPIC_API_KEY=<your workshop key>
python 01_code_execution.py
```

When that export is missing from the shell, the step fails, and the error that the Code with Claude code-along's README ties to this cause is `authentication_error`.